**`rlg_`, `rlt_`, or the model name?**

*The Claude rate limits response has a group ID starting with `rlg_`, another ID starting with `rlt_`, and model names. Which one goes in the URL when I update a workspace's limits?*

Use the `rlt_` one, such as `rlt_01NwFawrTvAijwqn8AjKVBPS`, as `rate_limit_id` in `POST /v1/organizations/workspaces/{workspace_id}/rate_limits/{rate_limit_id}`. The Rate Limits API, part of the Admin API, gives it to you in two places: the top-level `id` of the group's entry on the organization rate limits endpoint, and the `rate_limit_id` field of the group's entry on the workspace list endpoint. The workspace list shows only overrides by default, so for a group without one, add `include_inherited=true` to get the groups you can set limits for. Setting limits isn't available on Claude Platform on AWS.